A frontend engineer at a home-goods retailer has been asked to build the cards that a new shopping assistant will show to customers. Before she opens her design tool, she wants a full list of what the agent can put on screen.

In the anthropics/commerce-agents reference repo, each such component is a tool that the model calls, and the shopping agent's built-in set is defined in `shopping_agent/enrichment.py` (under `shopping-agent/core/`). There are eight of them:

- `present_products`
- `present_comparison`
- `present_plan`
- `present_guide`
- `present_order_status`
- `checkout`
- `present_suggestions`
- `present_disclosure`

Two need a note. The `checkout` component renders the cart without charging anything, and `present_disclosure` is registered only with `enable_disclosures`. The values on her cards, such as titles, prices and images, are joined by the server from records that tools returned in the session.